**I write our GitBook pages as markdown in my IDE, in a Git-synced repo. Is the GitBook plugin for Claude still useful in that setup?**

Yes, through its `write-docs` skill. That skill writes, authors, edits and formats GitBook documentation pages, and it is meant to work in Git-synced repos, in IDEs, or in any text editor. Your setup matches the first two directly. The skill's description says to use it whenever a task involves creating or editing a GitBook markdown page, so both drafting a new page and revising an old one fall within `write-docs`.